# Handoff sheet: from the AWS engineer to the Claude Console admin

Customer-owned storage for Enterprise Frontier Safeguards (EFS), a Claude Platform beta, puts Sealed Safety Data in an Amazon S3 bucket in your AWS account. When one person manages AWS and another is the Organization Admin in the Claude Console, this sheet splits the work.

**The AWS engineer supplies**

- The AWS account ID and AWS region where the bucket will be created.
- A name for **New bucket name** that no bucket you already own uses.
- A choice among **CloudFormation**, **Terraform**, and **Your own tooling**.

**The admin, in the Connect storage dialog**

1. Selects **Amazon S3**, clicks **Continue**, and enters the account ID, region, and name.
2. Picks the agreed option at **Create in AWS** so the engineer can create the resources. If that step's file has already been run, the admin goes straight to **Test setup**.

**The admin, before choosing the bucket for a workspace**

Confirm which Anthropic organization you are in. Selecting the bucket ties it to that organization, and you should regard this as permanent. Teams that script the step face the same rule: the first successful Admin API attach ties the bucket, its name, KMS key, and IAM roles to the organization of the key or token.

**The admin, after saving the workspace**

The save turns Anthropic Human Review off, and this can take up to 2 hours. Open the workspace's side panel on the Workspaces page and read **Case review by**:

- **My organization** means the save worked.
- Any other value means you open the workspace on the **Data retention** page and click **Save** again, even without edits.
- If you can't save again, or the value still isn't **My organization**, contact your Anthropic account team before sending real traffic.